**Q: I run a small sales team and I'm new to all of this. What would we actually do day to day with the Sybill plugin in Claude?**

Sybill's listing in the Claude marketplace names four uses. You can surface action items from calls, meaning the follow-up tasks that came up in conversation. You can identify at-risk deals. Before a meeting, you can prepare with the full conversation history. The fourth use looks past any single call or deal: spotting patterns across your team's interactions. These four are Sybill's own description of what the plugin supports once it is connected to Claude, and they sit within its broader offer of asking questions about sales conversations, deals and pipeline.